**Worked example: planning a plugin with a hook and an MCP server**

Suppose a developer wants a Claude Code plugin that includes a PostToolUse hook and an HTTP MCP server, and has the Plugin Developer Toolkit (plugin-dev) from the claude.com plugin marketplace installed.

First comes a check of coverage. PostToolUse is one of the hook event types that plugin-dev's hook development skill handles, alongside PreToolUse, Stop and 6 other event types. HTTP is one of the four kinds of MCP server that its MCP server integration skill addresses; the others are stdio, SSE and WebSocket. Both parts of the planned plugin fall within the toolkit's scope.

Next, the developer starts the guided workflow:

```
/plugin-dev:create-plugin
```

This launches 8 phases that lead the developer through discovery, planning, design, implementation, validation, testing, and documentation.

Throughout the work, the developer has the material bundled with plugin-dev to draw on. The marketplace listing puts it at approximately 21,000 words of documentation, 12+ working examples, and 6 production-ready validation scripts.

The toolkit's stated emphases also bear on how the plugin gets built. It stresses security-first development, and it favors configurations kept portable through environment variables. It also emphasizes progressive disclosure patterns, which weigh context efficiency against the need for comprehensive guidance when that guidance is called for.